Andre reviews product releases for several clients at a small law firm and wants each client's files kept apart.

The launch-review skill in the product-legal plugin of Anthropic's claude-for-legal repository handles this through matter workspaces, set under `## Matter workspaces` in the practice-level CLAUDE.md. They are disabled by default for in-house users, who get practice-level context instead. If they are enabled and no matter is active, the skill has Claude ask which matter applies. Andre can say `practice-level` or run:

```
/product-legal:matter-workspace switch <slug>
```

Claude then loads the active matter's `matter.md` for its context and overrides, and writes outputs to:

```
~/.claude/plugins/config/claude-for-legal/product-legal/matters/<matter-slug>/
```

The skill forbids reading another matter's files unless `Cross-matter context` is `on`.